# What to put in front of Claude Fable 5, and what to keep out of view

A harness is the application code that runs an agent: it assembles prompts, executes tools and decides what the model sees. For Claude Fable 5, three of those decisions affect long-running work.

**Supply the purpose.** Claude Fable 5 tends to do better when a request comes with its intent. With that context it can tie the task to relevant information instead of guessing why the task was asked. This matters especially for long-running agents that draw on several workstreams. A reusable frame:

```text
I'm working on [the larger task] for [who it's for]. They need [what the output enables]. With that in mind: [request].
```

**Supply somewhere to write.** Claude Fable 5 performs particularly well when lessons from earlier runs can be recorded and consulted later. The storage can be as plain as a Markdown file. The prompt that governs it should ask for one lesson per file, headed by a one-line summary, covering both corrections and approaches that were confirmed, each with the reason it mattered. It should also rule out saving what the repository or chat history already holds, prefer updating an existing note to adding a duplicate, and require deleting notes that prove wrong.

**Withhold the token countdown where possible.** In very long sessions, Claude Fable 5 occasionally proposes a new session, offers a summary and handoff, or cuts its own work short. The most frequent trigger is a harness that displays the remaining token count to the model. When the count cannot be hidden, add:

```text
You have ample context remaining. Do not stop, summarize, or suggest a new session on account of context limits. Continue the work.
```